The client-report skill in Anthropic's anthropics/financial-services repository follows a workflow of eight steps to build a client performance report. Step 1 sets the report parameters, Step 2 is the performance summary, Step 3 the allocation overview and Step 4 the holdings detail. Market commentary comes at Step 5, the activity summary at Step 6, planning notes at Step 7 and output at Step 8.